A travel-app developer runs her TypeScript Agent SDK agent in `plan` permission mode. Two in-process MCP tools are marked `permission_policy: "always_ask"`. Calls to `book_seat` reach her `canUseTool` approval callback, but calls to the read-only `lookup_fares` sometimes don't, and she wants to see each one.

In `plan` mode, while auto mode is available and its plan-mode review is on, calls to an `always_ask` tool annotated `readOnlyHint: true` go to the auto mode classifier, which can allow them. Calls to other `always_ask` tools reach the callback.

To route the read-only tool to the callback too, she adds `destructiveHint: true` alongside `readOnlyHint: true` in the annotations passed to `tool()`:

```typescript
{ annotations: { readOnlyHint: true, destructiveHint: true } }
```

The `always_ask` policy list needs Agent SDK v0.3.301 or later and Claude Code v2.1.301 or later.